**Research analyst quickstart: session model and portability**

The research analyst quickstart is a Claude Managed Agents (beta) application presented as a browser chat and built with Vercel's Chat SDK. Behind every conversation stands one persistent session, the running agent instance that holds the transcript and streams the reply. The handler is portable: replace the Chat SDK adapter, and the same handler serves Slack, Teams, Discord, or WhatsApp. The code is in `managed-agents/chat-sdk` within `anthropics/claude-quickstarts`.